**Enable for your team**

**Enable for your team** is the switch that turns on Claude in Chrome, Anthropic's browser extension, for an organization that uses Claude Desktop on third-party (3P). An admin finds it on claude.ai: open **Organization settings**, then the **Claude in Chrome** page. With the extension on, Claude can open and work in tabs of a user's browser during tasks and Code sessions. This applies only to organizations managed from the Enterprise Admin Console.